**Does the advisor's thinking count if I cap its output, or only the advice it writes?**

Both count. On the advisor tool (beta, Messages API), `max_tokens` bounds the advisor model's total output for each call, meaning thinking and text together. The smallest value allowed is 1024.

```json
{
  "type": "advisor_20260301",
  "name": "advisor",
  "model": "claude-opus-5-6",
  "max_tokens": 2048
}
```

The setting has a second effect: results gain a `stop_reason` field, whether they are plaintext (`advisor_result`) or encrypted (`advisor_redacted_result`). Leave `max_tokens` off the tool definition and neither variant includes `stop_reason`. Managed Agents configures its advisor differently and has no `max_tokens` option for it.